A podcast studio's app has Claude draft multi-hour audio drama scripts. After enabling continuation, the developer receives a response that stopped at `max_tokens`. Its `content` shows just a thinking block, and she wonders where the half-written script went.

This is the layout of a paused response in Resumable Messages, the Claude API beta that uses the `resumption-2026-10-08` header. Three fields matter:

- `content` holds the blocks that are complete, here the `thinking` block.
- `incomplete_content` holds unfinished items. The partial script is an `incomplete_text` item.
- `stop_details.resumption` has the type `available` and the resumption token, which stands for the incomplete block.

To finish the script, her next request includes the blocks from `content` and the token. The `incomplete_text` item stays out of that request, because the API replays the incomplete block when the turn resumes.